**How to find out why texts aren't reaching Claude Code over iMessage**

Texts that never reach the assistant are one of the situations that `/imessage:configure` is meant for. This skill belongs to the iMessage plugin (`imessage@claude-plugins-official`, in Anthropic's claude-plugins-official GitHub repository), and it checks the channel setup and reviews access policy. These steps follow its checks.

1. **Test Full Disk Access.** The plugin's server needs this macOS permission to read the Messages database. Run:

   ```
   ls ~/Library/Messages/chat.db
   ```

   If the command fails with "Operation not permitted", the permission is missing. Open System Settings → Privacy & Security → Full Disk Access and grant it to your terminal, or to your IDE if that is where Claude Code runs.

2. **Read the access policy.** It lives in `~/.claude/channels/imessage/access.json`. A missing file means the defaults apply: `dmPolicy: "allowlist"` and an empty allowlist, the list of senders who are let through. In that state, no other person has been allowed yet.

3. **Allow the sender.** Find the person's handle, which is a phone number in the form `+15551234567` or an email address in the form `someone@icloud.com`, and pass it to the access command. Both values here are samples:

   ```
   /imessage:access allow +15551234567
   /imessage:access allow someone@icloud.com
   ```

4. **Have the person text again.** No restart is needed. The plugin re-reads `access.json` on every inbound message, so a change made with `/imessage:access` takes effect immediately.